**Can eligible and ineligible customers share one workspace once we offer ZDR?**

Plan on separating them. For the Claude models that your zero data retention (ZDR) terms cover, you divide requests from your end customers (the customers of your product) into two groups, and a workspace for each group is one way to do it:

- Requests for **eligible** end customers get ZDR.
- Requests for end customers who are **not eligible** get standard data retention.

On Claude Platform, ZDR applies to a workspace, which is why a pair of workspaces fits this split. As an example, a company with ten eligible and thirty ineligible end customers would send the ten customers' traffic to the ZDR workspace and the other thirty's traffic to the standard one.